Scanning just the current branch's changes takes one extra flag, `--changes`, on a command that is run from a terminal inside the repository. On Linux that command names a provider (`anthropic`, `bedrock`, `vertex` or `foundry`), and Ubuntu 24.04 and later releases also need `--sudo`. Typing `y` at the prompt accepts the time and token cost, while `n` cancels. For example, on Ubuntu 24.04:

```
claude-security --tui --provider anthropic --sudo --changes
```

This launches the full-screen scan view of the Claude Security plugin for Claude Code.